**Enabling channels for a console organization**

Users who authenticate Claude Code with an API key through the console gained support for the `--channels` flag on May 4, 2026, in Claude Code 2.1.128. For a console organization with managed settings, the flag is not enabled until one more setting is in place. That required setting is `channelsEnabled`, with this value:

```
channelsEnabled: true
```